Three remedies are available when a search through the Zoom MCP server comes back without anything useful about meetings: turn on Smart Recording and Meeting Summary, search over a wider window, or use `recordings_list` as a fallback. They address two likely causes, namely unindexed data and absent AI Companion features. This advice comes from the zoom-mcp runbook in the partner-built Zoom plugin, held in Anthropic's knowledge-work-plugins repository.